A beekeeping advisor on Claude Opus 5.5 scores Claude's past thinking blocks and deletes the ones it judges dull, wherever they sit. The Claude API diagnosis header then reads:

```
kind=predecessor_missing; pattern=not_applicable
```

With preserved thinking, a block's signature records the thinking block before it, and a chain check verifies that link on replay. Removing a block from the middle, or moving one, fails that check even when the rest of the prefix is intact; the kinds are `predecessor_missing` and `predecessor_reordered`.

The replayed thinking blocks must form a contiguous window of the original sequence. Drop from the front or from the back, never from between. If the app is forced to strip blocks, make the strip deterministic and record it, so that every later request replays the same selection.